**I want to add an init container to my claim-path SandboxTemplate that mounts the token volume under a different name. Will `cma-dispatcher` allow it?**

No. On the claim path (`-claim-mode sandbox_claim`), the `cma-dispatcher` preflight requires a `fetch` container that mounts the projected token volume and a `worker` container. No container other than `fetch`, init containers included, may mount that volume or the CA, under any volume name, or set `CMA_DISPATCHER_URL`, `CMA_SA_TOKEN_FILE` or `CMA_CA_FILE`. Renaming the volume does not get around the check.

The same check requires the pod to leave `shareProcessNamespace` unset or false and to set `automountServiceAccountToken: false`. No container may read a Secret of type `kubernetes.io/service-account-token`.